The Polywhaler plugin for Claude, which looks up large trades on Polymarket and Kalshi, is read only apart from the watchlist of wallets that the user follows. None of its tools can place orders, move money or access a trading account. Claude can use it to research prediction market trades and wallets, but it gives Claude no means of trading.